Topics is the part of Claude's Memory settings that lists everything Claude remembers about a user. The contents are kept as a list of short files, and the user can read, edit, or delete each one. An edit applies broadly: according to Anthropic's August 25, 2026 announcement, a correction made in one file carries into every conversation from then on.